"Voice and Intelligence: Building the Human Interface for Customer Experience", the on-demand webinar with Vapi's Nikhil Gupta and Anthropic's Marius Buleandra, cites two scale figures on its claude.com page. The description ends with the sentence "Built on the platform behind 1 billion+ calls and 1M+ developers." The first number counts calls and the second counts developers, and both are given as the webinar page's own claim about that platform.